An alert fires whenever a fishing-charter planner receives a Claude API response without reasoning in it. It goes off mostly after tide-table lookups, even though the developer runs at effort `xhigh`.

The alert is flagging normal behavior. In a tool loop with thinking, Claude determines the need to think afresh for each request, so a `thinking` block can be absent before a call or after a result. Typically the bulk of the reasoning lands in the first request following user input. A request that does nothing but process tool results can skip thinking at any effort level, `xhigh` and `max` included.

The developer can turn the alert into a plain metric. Looking for `thinking` blocks in a response is how to confirm whether Claude thought on that request, and the code should handle responses both with and without them.